Backing up or migrating a whole tracked project is done by exporting and importing it as JSON in one Claude marketplace project tracker. The same tracker follows changes to its data through an activity log, about which its listing says, "Every mutation is automatically tracked." The plugin with both features is Saga — Project Tracker for AI Agents.